In Claude Managed Agents, thinking follows the service's own per-model settings whenever no thinking setting is sent. Anthropic's October 2026 test of 79 scripted tasks relied on those settings for both models, setting only Claude Haiku 5.5's effort to `medium` and sending no output limit. Claude Haiku 5.5 used thinking in 59% of requests, and Claude Haiku 4.5 used it in 22%. The results therefore compare each model as served.